**Why is my skill suddenly asking permission for tools it lists in `allowed-tools`?**

*My personal Claude Code skill ran without prompts until our admin locked hooks. My other skills are fine.*

Check whether that skill declares `hooks` in its frontmatter. When managed settings include `"hooks"` in the `strictPluginOnlyCustomization` array, a personal or project skill that declares `hooks` loses its `allowed-tools` pre-approval. Claude Code then shows permission prompts for the tools listed in that field.

Two cases keep the pre-approval. A skill that declares no `hooks` keeps it, which probably explains your other skills. A skill that does declare `hooks` also keeps it when it runs in a subagent through `context: fork`.